**openshell-policy sends no alerts**

The openshell-policy reference in anthropics/claude-quickstarts has no alerting. A network-rule proposal left for a person to decide, a circuit breaker that tripped and stopped a session, and an audit collector that died each appear only as a line in a file or a terminal. Its README advises operators to run the services under a supervisor that restarts them, and to watch the agentpolicy ledger for these three entries:

```
"action": "escalate"
"kind": "stop"
"kind": "audit_gap"
```